A library digitization project tags thousands of scanned book records overnight with the Claude API. Every request shares a long cataloguing guide, which the developer already caches. She wonders whether moving to a cheaper offline mode would force her to choose between the two savings.

She can have both. Batch processing, where requests are submitted for asynchronous handling, takes 50% off every token in the request. That includes cache reads and cache writes from prompt caching, so the two discounts stack.

Her move is to keep caching the guide and submit the tagging requests as a batch. Two conditions belong in her estimate. Cache hits inside a concurrent batch are best-effort, so some requests may not read the guide from cache. Results also arrive asynchronously within 24 hours, a window that is an expiry and not an SLA.